An hour-long prompt cache on the Claude API has to be requested explicitly, because the TTL (time to live) defaults to 5 minutes. Go code that uses `anthropic.NewCacheControlEphemeralParam()` gets that default. To move to 1 hour, replace the helper call with a struct literal from the Claude Go SDK that names `anthropic.CacheControlEphemeralTTLTTL1h`:

```go
// 5 minutes (default)
CacheControl: anthropic.NewCacheControlEphemeralParam(),

// 1 hour
CacheControl: anthropic.CacheControlEphemeralParam{TTL: anthropic.CacheControlEphemeralTTLTTL1h},
```